An argument assignment stays an argument for below-level students when Claude differentiates a writing lesson, because turning it into a summary would reduce the writing purpose. Students in every proficiency tier answer one prompt with one purpose, and the difference between tiers lies in structural support: frames, organizers and models. This approach to writing lessons is prescribed by the English language arts reference file of Anthropic's `k12-lesson-differentiation` skill.